A game studio generates quest dialogue with Claude from ECS tasks. Its deployment script trades an AWS identity token for Claude API credentials as a smoke test, and the engineer needs to know what a passing result looks like.

That trade is the Workload Identity Federation exchange, made at `https://api.anthropic.com/v1/oauth/token`. A successful exchange returns two values worth checking:

- `access_token`, a token that starts with `sk-ant-oat01-`
- `expires_in`, a value measured in seconds

The script can pass when the response holds an `access_token` with the `sk-ant-oat01-` prefix, and it should read `expires_in` as seconds. A rejected exchange looks different: it can come back as an opaque `401` `authentication_error` with the message `Authentication failed`, and the authentication history page in the Claude Console shows the deny reason.